**`Bash` and `Bash(*)` rules cover Monitor WebSocket watches**

`Bash` and `Bash(*)` are permission rules that match every Bash command in Claude Code. Written as a deny or ask rule, either one also covers WebSocket watches opened by the Monitor tool, which can cause a refusal, or a prompt despite your `Monitor` allow rule. Narrow the rule to the commands you mean, such as `Bash(rm *)`, to let the watches run. Ask rules, and deny rules added during a session, cover these watches in v2.1.319 or later.